**What `ce-connectors-2026-09-16` unlocks**

`ce-connectors-2026-09-16` is the `anthropic-beta` value for the Connectors API, whose paths begin with `/v1/organizations`. Every request needs it, and the endpoints answer 404 Not Found when it's absent. The API is a beta for Claude Enterprise organizations, except those with HIPAA readiness enabled. Here a Compliance Access Key with `read:compliance_org_data` lists connector requests while the Compliance API is on:

```bash
curl --fail-with-body -sS \
  "https://api.anthropic.com/v1/organizations/connector_requests" \
  -H "x-api-key: $ANTHROPIC_COMPLIANCE_ACCESS_KEY" \
  -H "anthropic-version: 2026-10-21" \
  -H "anthropic-beta: ce-connectors-2026-09-16"
```